**A batch job that dies on one failed start**

Every night Amara's script runs an agent over forty repositories. When command confinement fails to start for one of them, an exception takes down the whole batch and she can't see why.

With the TypeScript Agent SDK, an enabled sandbox that fails its startup check makes `query()` report a `result` message whose `subtype` is `"error_during_execution"` and whose `errors` field holds the reason. A single message `query()` call then throws after yielding that error result. Amara can log the reason inside the loop and wrap the loop in a try block to continue past the failure:

```typescript
import { query } from "@anthropic-ai/claude-agent-sdk";

try {
  for await (const message of query({
    prompt: "Run the test suite",
    options: { sandbox: { enabled: true } }
  })) {
    if ("errors" in message) console.log(message.errors);
  }
} catch (error) {
  console.log(`Session ended with an error: ${error}`);
}
```

To run unsandboxed instead of failing, she could set `failIfUnavailable: false`.